**Earlier subagent compaction and an early CLI version check**

A client that needs the Claude Code CLI version ahead of the first turn can read it from the `initialize` control response, where release 0.3.296 of the TypeScript Claude Agent SDK placed it under `claude_code_version`. The release served a second need too. For a subagent that should auto-compact sooner than the main conversation's window would have it, `AgentDefinition` received a setting of its own, named `autoCompactWindow`.